**Content arriving although nothing was selected**

An OpenTelemetry collector may receive content from Cowork even though the organization never chose any, because certain older Claude Desktop versions send it in that situation. Current Claude Desktop versions, the web, and the mobile app limit events to metadata instead. This is the behavior of Cowork monitoring on Team and Enterprise plans when both the **Content capture** checkboxes and the `otlpContentCapture` device key are left unset.